Printing every streamed object was enough for a first look, but a trivia-night app now needs just the agent's words on screen. Its agent runs on a self-hosted Claude Managed Agents server, where the reply comes through the session's event stream as `agent.message` events. Each has a `content` list of blocks, and the words are in the blocks whose type is `text`.

In Python, inside an open `client.beta.sessions.events.stream(session_id)` block named `stream`:

```python
for event in stream:
    match event.type:
        case "agent.message":
            for block in event.content:
                if block.type == "text":
                    print(block.text, end="")
```

The type check comes before `block.text` is read. This fragment covers only the printing. A complete loop also ends on `session.status_terminated`, and on `session.status_idle` when `stop_reason.type` isn't `requires_action`.